**An accepted event that never shows up in the event list**

Suppose every thread of a Claude Managed Agents session has paused because spend hit the session's budget cap, and the client then tries to halt the agent. The request succeeds, yet nothing new is listed among the session's events and no thread changes state, since none was left running. Open workflow runs are the exception: they can be paused by it, the same as at any other moment. The event behaving this way in the Managed Agents beta is `user.interrupt`. Continuing the threads' work requires changing or removing the budget.